A developer of a lab-data analysis agent wrote a history inspector that assumes each reply from Claude holds one piece of reasoning and one answer. On turns involving tools, the inspector's counts come out wrong.

The assumption doesn't hold on the Claude API. A single assistant conversation turn might include multiple content blocks, for example when tools are used. It might also include multiple thinking blocks, for example with interleaved thinking. A count of turns and a count of thinking blocks can therefore differ.

This matters when working with thinking block clearing, the `clear_thinking_20251015` strategy of context editing (beta, header `context-management-2025-06-27`). The strategy manages `thinking` blocks from earlier assistant turns, and any of those turns could hold several. The developer should fix the inspector to handle several blocks per turn before using its numbers to choose a `keep` setting.